Edits to several parts of a system prompt can travel together in one eval hill-climbing round if they all follow from the same explanation of why cases of a Claude-powered app fail. Each hunk of the unified diff has to address that one behavior, and the verdict after the eval run covers the patch as a whole: keep all of it or revert all of it. Meeting these conditions is what lets a wide-reaching root-cause fix count as one change.